Nothing arriving at your AI security server, although the individual check switches are on? In Claude Enterprise's Inference hooks, those switches all depend on one main control, **Enforce verdicts**, and none sends anything until it is on. Once it is, Claude waits on the server's verdict for each enabled check. Allow roughly a minute for the new state to spread to all Anthropic servers, and note that in-flight requests complete the old way. Turning the control off later stops every check on the same timing but preserves your settings.